**I want a fully unattended pipeline to create an admin-level service account through the Claude API. Any catch?**

There may be one. When you call the beta endpoint `POST /v1/organizations/service_accounts` with `organization_role` set to `"admin"`, you may need an interactive credential, which means either a user OAuth token or a Console session. In general the endpoint takes an OAuth access token with the `org:admin` scope, obtained from `ant auth login --scope org:admin` or from a workload identity federation rule. For the `admin` role, though, the federation route might not be sufficient, so plan for the possibility that a person's credential is needed. An Admin API key is no workaround, since this endpoint does not accept them.